Before merging a large pull request, Kofi asks Claude Code to review it and put the findings on the PR as a comment so that his reviewers can read them. He remembers that this used to start an extra cloud session just to do the posting, and he wants to know what happens now.

Claude Code 2.1.269 changed the behavior of this command:

```
/ultrareview --post
```

It now posts the PR comment directly when the findings arrive, and it prints the link to that comment. Previously it started a second cloud session to post the comment, and that step is gone. Kofi can take the printed link and send it to his reviewers as soon as the findings are in.